**Now that we manage Claude Code from the Enterprise Admin Console, developers are locked into our provider and rules, aren't they?**

They aren't. The console by itself has no way to require the organization sign-in. What Claude Code applies at sign-in is a client-side control, and you shouldn't treat it as a security boundary. A developer who signs out, or who never signs in, can go on using Claude Code in the terminal and in VS Code with their own provider, their own Claude login, or an API key, and none of your console settings apply to those sessions. Requiring the sign-in takes managed settings deployed on the developer's computer, and that requirement stops Claude Desktop sessions on computers that also run Claude Desktop on your provider.